Bundle repositories updates in the Claude Tag API (beta, Claude Enterprise organizations only) remove every GitHub repository that is missing from a list you send. The removal isn't limited to entries that you knew about. If someone adds a repository to the Claude Tag Bundle in claude.ai after you read the list, and you then send a list built from that earlier read, the newly added repository is dropped too.